**When a drafted demand letter may not apply as written**

Three situations call for confirmation before a demand letter goes out: the facts involve a different forum, they involve a different counterparty's home state, or they raise a choice-of-law question. The reason is that deadlines, fee-shifting, statutory hooks and legal rules differ materially between jurisdictions, while the draft rests on the single jurisdiction named at intake and that forum's settlement-communication rule (FRE 408 federally, the state equivalent elsewhere). This warning accompanies letters produced by `demand-draft`, a skill in Anthropic's litigation-legal plugin from the claude-for-legal repository.